**What happens if I index a response field the Rust SDK doesn't model and the API didn't return it? And how do I index it in the first place?**

You get JSON null. To reach a field that the Anthropic Rust SDK (in beta) has no type for, convert the typed response into JSON with the `serde_json` crate and look the field up by name. Add the crate first with `cargo add serde_json`, then:

```rust
let message = client.messages().create(params).await?;
let fields = serde_json::to_value(&message)?;
println!("{}", fields["new_field"]);
```

Replace `new_field` with the name you're after. When the Claude API response includes that field, you see its value; when the response has no such field, `fields["new_field"]` is null.